**Lab exercise: listing plugin shares with the Python SDK**

*Setup.* You need a Claude Enterprise organization without HIPAA readiness enabled (Claude Console organizations lack the Plugins API) and an Enterprise Admin API key with `read:plugins`. A share records an audience to which a member has opened a plugin that the member owns. Run this code:

```python
client = anthropic.Anthropic()

shares = client.organization.plugins.shares.list("plugin_01Mr2wP7sU3aJ8vX5cY6nS9t")

for share in shares:
    print(f"plugin_id: {share.plugin_id}")
```

*Questions.*

1. Which endpoint lists shares, and how are the results ordered?
2. Does the loop need paging logic?
3. Nothing prints. What does that show, and how would an organization-owned plugin behave?
4. A `plugin_share` names a group, yet the group cannot use the plugin. What is one explanation?
5. Can the script revoke a share?
6. A share given in June shows an August `granted_at`. Why?

*Answers.*

1. `GET /v1/organizations/plugins/{plugin_id}/shares`, sorted by `granted_at` descending. Targets are `organization` (every member), `rbac_group` (a group) or `organization_member` (a named member), and `target_type` narrows the list.
2. No. Iteration fetches more pages automatically. Code that pages by hand treats an empty page as the whole list only when `next_page` is `null`.
3. The owner has not shared the plugin, which produces an empty list. An organization-owned plugin returns `404`, since shares exist only on member-owned plugins.
4. That kind of sharing may be turned off for the organization in claude.ai. A listed share grants access only while it is on.
5. No. Shares are read-only in this API.
6. The owner changed the share in claude.ai in August, and `granted_at` took the time of that change. The object also carries `type`, `plugin_id` and a `target` such as `{"type": "organization_member", "user_id": "user_..."}`.